Amara, a QA engineer, needs a fake server reply so that her tests of a tunnel lookup screen can run offline. She had been guessing at field names and wants a fixture that matches the real shape.

The example 200 response of the Claude API's Get Tunnel endpoint (`GET /v1/tunnels/{tunnel_id}`, which fetches an MCP tunnel by ID) gives her that shape:

```json
{
  "id": "id",
  "archived_at": "2019-12-27T18:11:19.117Z",
  "created_at": "2019-12-27T18:11:19.117Z",
  "display_name": "display_name",
  "domain": "domain",
  "type": "tunnel"
}
```

The JSON object has six fields: `id`, `archived_at`, `created_at`, `display_name`, `domain` and `type`. In this example `type` is `"tunnel"`, while `archived_at` and `created_at` hold timestamps. Amara saves it as her fixture and plans to recheck it against live responses, because the Tunnels API is in research preview and may change without a deprecation period. Live calls require the `anthropic-beta: mcp-tunnels-2026-06-22` header.